**Q: When someone mentions @claude on a pull request, what does Claude actually get to read? I'm curious how that text is assembled.**

In Claude Code Action (anthropics/claude-code-action), an `@claude` mention runs tag mode, where `prepareTagMode()` from `src/modes/tag/` builds the prompt. It fetches GitHub data with `src/github/data/fetcher.ts`, formats that data as markdown with `src/github/data/formatter.ts`, and writes the result to a temp file through `createPrompt()`. The prompt includes the issue or PR body, the comments, the diff and the CI status.

Agent mode, used when a workflow supplies the `prompt` input, works differently. It is prepared by `prepareAgentMode()` from `src/modes/agent/`, and the user's prompt is written directly. The repository's CLAUDE.md calls prompt construction the most important part of the action, since the prompt is what Claude sees.